`advisor`, `subagents`, and `workflows`, the settings inside an agent's `multiagent_20261001` object in the Anthropic Terraform provider, aren't changed by being removed from the configuration. The Claude Managed Agents agent keeps whatever value it has for the removed setting. Turning one off takes an explicit `disabled = {}` written inside it:

```hcl
multiagent = {
  multiagent_20261001 = {
    advisor = { disabled = {} }
  }
}
```